**What value format does each signing key option want? Setting up agent tokens on self-hosted Claude Managed Agents and I haven't picked where the key lives.**

There are three options, each with its own kind of value, and you use exactly one:

| Setting | Value |
| --- | --- |
| `agent_identity.key_file` | The path of the PEM private key |
| `agent_identity.key_secret` | The name of the secret in your secret manager that holds the PEM private key, written without `secret_store.prefix` |
| `agent_identity.kms_key.key` | The key's ARN for `aws_kms`, or the resource name of one key version for `gcp_kms` |

For the key management service route, `agent_identity.kms_key.provider` is `aws_kms` or `gcp_kms`, and `kms_key.key` is required with it. You also need `agent_identity.issuer`.